**Q: From experience I believe Zoom's account-level domain lookups and webinar registration settings are master-only scopes. Does the Zoom plugin's scope list agree?**

It does. The granular OAuth scopes reference in the partner-built Zoom plugin, in Anthropic's knowledge-work-plugins repository, maps Zoom endpoints to permission strings and shows only `:master` scopes for these calls:

- Get an account's webinar registration settings: `account:read:registration_settings:master`
- Update an account's webinar registration settings: `account:update:registration_settings:master`
- Get account's managed domains: `account:read:managed_domains:master`
- Get account's trusted domains: `account:read:trusted_domains:master`

One more endpoint belongs with them: "Update options" lists only `account:update:options:master`. None of these five has an `:admin` scope in the reference.